**Operator runbook: hosting a Python webhook receiver for a self-hosted sandbox**

This runbook is for whoever deploys a Python service that wakes a Claude Managed Agents self-hosted worker, meaning a process on your infrastructure that executes a session's tools. The service exposes the handler below. `drain()` is the coroutine that claims queued work items and services them.

```python
client = anthropic.AsyncAnthropic(auth_token=environment_key)
running: set[asyncio.Task] = set()

async def handle(raw: bytes, headers: dict[str, str]) -> dict:
    event = client.beta.webhooks.unwrap(raw.decode(), headers=headers)
    if event.data.type != "session.status_run_started":
        return {"status": "ignored"}
    task = asyncio.create_task(drain())
    running.add(task)
    task.add_done_callback(running.discard)
    return {"status": "accepted"}
```

**Set the signing key in the environment.** No key appears among the arguments to `unwrap()`. The client reads it from `ANTHROPIC_WEBHOOK_SIGNING_KEY`, so export that variable wherever the process runs.

**Route raw bytes to the handler.** `handle` expects the request body as `bytes`, decodes it itself, and submits it together with the headers for verification.

**Read the responses correctly.** `{"status": "accepted"}` means the event type was `session.status_run_started` and a drain was started. Every other event type gets `{"status": "ignored"}` and starts nothing. An accepted response does not mean that the session run has finished.

**Do not stop the process after the response.** The drain continues once the delivery is acknowledged, and the process has to stay up until it completes. The `running` set holds a reference to each task, which is needed if your framework may garbage-collect it.

**Reject changes that await the drain.** Replacing `asyncio.create_task(drain())` with `await drain()` holds the HTTP response open for the length of a session run, and a run outlasts the webhook delivery timeout.